When a Claude model does the grading, the absolute scores it assigns may differ from the results published for the same benchmark. That caveat applies to one of the runs behind Anthropic's Claude Platform cost measurements: 210 tasks from a released gold set, each attempted once on August 2, 2026, with knowledge-work deliverables judged against task rubrics. The benchmark in question is GDPval, which OpenAI released in 2025.